Claude Platform lists interleaved thinking as eligible for zero data retention when it is used through `/v1/messages`. The feature lets Claude reason about a tool's output before its next call or its answer, so agents adjust their plan to what they find. Eligibility is qualified: restrictions apply to Covered Models, so the model in use matters when a workload relies on zero data retention.